**Adding a note to a permission answer with a screen reader**

People who use Claude Code in screen reader mode and want to say more than a chosen option when a permission prompt appears gained a way to do so on December 15, 2026, with version 2.1.348. After picking an option in the prompt, pressing the Tab key led to the new element, a note field attached to the permission prompt.